**We feed engineering drawings to Claude Sonnet 5.5 at `medium` effort. Would a zoom tool help it read the fine detail?**

Not at that level. For technical drawings, image tools help Claude Sonnet 5.5 only from `high` effort up, and they help most at `xhigh` and `max`. Effort is the setting that controls how much the model thinks, so raise it to at least `high` when you add the tool. The useful tools let the model crop, zoom, or run code on the image, and with them it reads dense charts and technical drawings markedly more accurately. Charts differ from drawings here, because on charts the tools help at every effort level. The [crop tool recipe](https://platform.claude.com/cookbook/multimodal-crop-tool) has a working tool definition.